Environment keys, which are generated in the Claude Console, don't work with the Claude Platform on AWS endpoint. A Claude Managed Agents worker on a self-hosted environment therefore uses one of two other credentials on that platform: AWS IAM with SigV4 signing, or an API key generated in the AWS Console. This is one of the three points on which Claude Managed Agents on Claude Platform on AWS differs from the first-party service.